**Seeing an older model than expected in Claude Code**

If Claude Code is running an earlier version than Opus 5.6 or Sonnet 5.6 even though you selected `opus` or `sonnet`, check three things. Fast mode being on while `opus` is your saved alias can cause it. Organization restrictions can too, when the listed version hasn't been allowed. Amazon Bedrock users may get an earlier model through Mantle or in a region that retains an older version. Each of these lets a model alias resolve below its listed version.